**Q: I'm new to running Claude Code self-hosted runners. What does a runner actually treat as an "idle" session? One of ours looked finished but didn't seem to count.**

A self-hosted runner counts a session as idle once its turn has ended, or while its turn is waiting on its user. There are exceptions, in cases such as these:

- The turn has ended and the session isn't waiting on its user, but a background task is still running.
- The turn is waiting on an approval that a non-MCP tool requested while that tool runs.
- The turn is waiting on an MCP server's `elicitation/create` request.

A leftover background task could explain what you saw. Such a session keeps its slot past the `--release-idle-session-min` limit. Self-hosted environments are in public beta on Team and Enterprise plans.